**Meeting minutes: evaluating drivers for a Claude web agent**

*Topic.* The group discussed whether to write a driver or adopt one for the browser toolset, which is in beta in Anthropic's Python and TypeScript SDKs. The driver operates the browser, and the SDK runs the configured checks before passing Claude's calls to it.

**1. Candidates.** Tomasz listed the four partners that publish their own drivers. Browser Use and Browserbase cover the browser toolset, the latter with a Stagehand driver. Daytona covers the computer toolset, which is for desktops. E2B covers both. Daytona was set aside because the project is browser work.

**2. Code to read.** Each remaining partner has code on GitHub, and readers were assigned:

- Amara reads the `browserbase/claude-cua-toolset` repository.
- Tomasz reads the Browser Use quickstart, `examples/integrations/toolsets-for-claude` in `browser-use/browser-use`.
- Wen reads the E2B example, `examples/anthropic-computer-use-orangehrm-js` in `e2b-dev/e2b-cookbook`.

**3. Trial conditions.** Wen asked whether the SDK screens URLs by default. Amara answered that it checks no URL until a URL policy is written. Trials stay on throwaway browsers until two items are done: the URL policy exists, and the browser profile is signed out of every account whose data or actions the team wouldn't hand to Claude.

**4. Fallback.** If no partner driver fits, the team writes its own and probably adds logging by overriding `execute`. Tomasz noted the cost of that override. The SDK would then offer Claude every member (toolset action) that's on by default, even if the driver serves only three. The unserved members would have to be turned off with the `configs` option before use.

**Actions.** Amara drafts the URL policy, Wen prepares the browser profile, and all three report on their reading.